No paid plan is required for the basics of a call in Zoom's pre-built video chat UI. Before the session, device selection and virtual background come from `preview`. During it, participants get `video`, `audio`, screen sharing (`share`), in-session chat (`chat`), a participant list (`users`) and grid or speaker views (`viewMode`). Device config, virtual background and stats sit in `settings`, and the button to leave or end the session is `leave`. All nine are Video SDK UI Toolkit components, as documented by the Zoom plugin in Anthropic's knowledge-work-plugins repository.